**How are the prompts nested when creating a Claude message batch in Go? I keep getting lost among the long struct names.**

There are three layers in the Go SDK's Message Batches API call. `anthropic.MessageBatchNewParams` holds `Requests`, a slice of `anthropic.MessageBatchNewParamsRequest`. Each of those has a `CustomID` and a `Params`, and `Params` holds fields such as `Model`, `MaxTokens` and `Messages`.

```go
req := anthropic.MessageBatchNewParamsRequest{
    CustomID: "ticket-42",
    Params: anthropic.MessageBatchNewParamsRequestParams{
        Model:     "claude-opus-5-6",
        MaxTokens: 16000,
        Messages: []anthropic.MessageParam{
            anthropic.NewUserMessage(anthropic.NewTextBlock("Summarize this support ticket")),
        },
    },
}
batch, err := client.Messages.Batches.New(ctx, anthropic.MessageBatchNewParams{
    Requests: []anthropic.MessageBatchNewParamsRequest{req},
})
if err != nil {
    log.Fatal(err)
}
fmt.Println(batch.ID, batch.ProcessingStatus)
```

The innermost type trips people up. It must be `anthropic.MessageBatchNewParamsRequestParams`. `anthropic.MessageNewParams` is a different type, even though most of the fields are the same.